For a firm that maintains legacy PHP websites, a developer wants a helper that can work on client code, and she needs handles to save so that her application can call the same helper later. In Claude Managed Agents, that helper is an agent, a persistent definition created through the PHP SDK's `$client->beta->agents->create()`. It takes a name, a model, a system prompt and a `tools` array:

```php
use Anthropic\Beta\Agents\BetaManagedAgentsAgentToolset20260401Params;
use Anthropic\Beta\Agents\BetaManagedAgentsWebFetchToolConfigParams;
use Anthropic\Beta\Agents\BetaManagedAgentsWebSearchToolConfigParams;

$agent = $client->beta->agents->create(
    name: 'Coding Assistant',
    model: 'claude-opus-5-6',
    system: 'You are a helpful coding assistant.',
    tools: [
        BetaManagedAgentsAgentToolset20260401Params::with(
            configs: [
                BetaManagedAgentsWebFetchToolConfigParams::with(enabled: false),
                BetaManagedAgentsWebSearchToolConfigParams::with(enabled: false),
            ],
        ),
    ],
);
```

The two values she keeps are `$agent->id` and `$agent->version`; a session can reference the agent by both. The call belongs in setup code, never in the request path. This code needs PHP SDK 1.0.0+, because earlier versions require a `type:` argument on most `::with()` calls.